RFC 9162 supplies both proof algorithms for the Access Transparency transparency log, the beta, append-only event record that Anthropic serves through the Compliance API. An inclusion proof shows that an event is committed under the root hash of a signed checkpoint. A consistency proof shows that a later checkpoint still extends an earlier one. The same RFC also specifies the Merkle tree over which those proofs are computed, so one document covers the tree and its two proofs. The text is at https://www.rfc-editor.org/rfc/rfc9162.